For a static-site publishing tool, a solo developer lists what Claude should do: revise Markdown files, run the build script, keep notes between sessions, click through a desktop preview, and check the live web for current facts. Everything runs on Amazon Bedrock's `bedrock-runtime` endpoint, which serves the `InvokeModel` and `Converse` APIs.

Four of those five wishes map to supported tool use. The Text editor tool covers file edits, the Bash tool covers the build command, the Memory tool covers notes, and the Computer use tool covers the desktop preview. The fifth has no server-side tool behind it on this endpoint. `bedrock-runtime` supports none of the server-side tools: web search, web fetch, code execution and advisor are all unavailable. The design therefore cannot count on those four tools for lookups or for running code.